LG CNS used Claude Code to deliver a multi-billion-won, next-generation rebuild of a Korean construction company's 20-year-old project management system. The migration took seven months and ran between November 2025 and June 2026. Its cost was roughly 50% of what a conventional rebuild would have cost, and the new system went live in June 2026.